The IT administrator at a growing software company has dozens of channels to look after. She doesn't want to configure Claude separately in each one, yet engineering needs more tools than everyone else, and only one sales group works with customer records.

Claude Tag's agent identity model handles this through inheritance. An admin defines an identity at the workspace level. The identity is the baseline set of connections and skills that Claude holds everywhere, and every channel inherits it by default. Where it makes sense, the admin overrides it at the channel level.

Anthropic's own examples match her case: granting the engineering channel access to GitHub and the data warehouse, or confining a CRM connection to a single private channel. She sets the common baseline once and adds overrides only in the channels whose work differs.